**I've heard Lovable lets you talk through an app's design before it writes anything, and that it didn't start out that way. True?**

That's correct on both counts. Lovable's first version took instructions and carried them out. The company later added chat-based planning, in which people work through what to build and how to structure it before any code is written. According to Anthropic's case study, the product began to feel like a partner as that planning layer matured. CEO Anton Osika described the shift in how the company viewed its own product: "We start seeing Lovable more as a co-founder than an AI software engineer."